A batch script that loops until a Claude API call succeeds will keep looping if the 429 it receives never clears. That happens when the organization has reached its monthly spend cap, since each new attempt fails the same way until access resumes. Give the loop a fixed maximum number of retries after a 429. On the Messages API, the error code `enforced_spend_limit_reached` identifies this case.